An operations engineer named Dede keeps finding leftover Claude Code processes and idle containers after customers cancel their jobs. The team's service uses the TypeScript Agent SDK and starts Claude Code through its own `spawnClaudeCodeProcess` function, which forwards the command, arguments and environment but nothing else. A nightly cleanup script is the current fix.

The missing piece is `signal`, the `AbortSignal` in the `SpawnOptions` object that the SDK hands to the custom spawn function. Passing it as the `signal` option of Node's `spawn()` stops the process after the query is aborted:

```typescript
import { spawn } from "node:child_process";

const spawnClaudeCodeProcess = ({ command, args, cwd, env, signal }: SpawnOptions) =>
  spawn(command, args, { cwd, env, signal });
```

When the process runs inside a VM or container, Dede's code also has to tear that VM or container down, when the signal fires or when the process exits.